Claude for Word can be installed by an individual user in three steps. First, open the "Claude for Microsoft 365" listing on Microsoft AppSource at https://marketplace.microsoft.com/en-us/product/office/WA200010725?tab=Overview. Second, select "Get it now" to install the add-in. Third, open Word, activate the add-in, and sign in with a Claude account. The add-in is available to Pro, Max, Team, and Enterprise plans.